Part 3 of Enterprise Frontier Safeguards (EFS) setup on Claude Platform on AWS, the setup check, verifies both of a workspace's storage settings before real traffic flows. EFS is in beta. For **Sealed Safety Data storage**, which receives encrypted prompts, responses and model reasoning, you send test requests and look for new objects in the chosen bucket. For **Safety Case and Transcript storage**, you select the workspace on the Claude Console Workspaces page and confirm that **Cases, transcripts** names the bucket you picked. Keep sensitive data out of every test request.